**After the alts brief runs, what shows up in chat? I'd rather not scroll through the entire table again.**

You won't have to. The alts-brief skill in Anthropic's Claude for Financial Advisors plugin tells Claude to open its chat response with the brief's Executive Summary, the same sentences that open the brief file, and then offer two to four directions for going deeper. Those directions must be ones the run can actually deliver, so there are fewer, or none, where no read of a platform returned positions. The position table and the flags stay in the file rather than being repeated in chat.